**A status panel that stays blank on a first run**

A new agent on `claude-sonnet-5-6` may log `thinking` blocks ahead of its tool calls whose `thinking` field is `""` every time. Claude Sonnet 5.6 is among the models that put notes between tool calls, known as progress updates (Claude API beta), into `thinking` blocks, and those models leave the text out unless the request asks otherwise. The cause is their default thinking `display` value, `"omitted"`. The request needs a different setting before any update text appears.